**Q: We moved our long-running agent to a Claude model with a 1M-token window. I assume context management is a solved problem for us now?**

It isn't; the failure just gets quieter. With a 1M-token context window, an agent without context management keeps running where a 200K model would have had its request rejected, but context rot sets in as the window fills. Context rot is the decline in a model's ability to recall information accurately as the token count grows. A document read early is still technically present, yet it ends up buried under everything read since, and recall of its details degrades. The agent finishes, but the quality of its final synthesis depends on that weakened recall. The Claude Cookbook (March 20, 2026) describes this for its baseline research agent.